A finance team lead has built a skill for monthly reporting and has been passing it to her analysts one at a time. She would like to give it to the whole group, and she also hopes that the analysts can explore interactive charts inside their Claude conversations. She asks the administrator whether either is permitted.

The administrator calls the Compliance API endpoint `GET /v1/compliance/organizations/{organization_id}/settings` with the organization's UUID and reads two Booleans from the `settings` list. `group_skill_sharing_enabled` reports whether members can share skills and plugins with groups. `inline_visualizations_enabled`, known to admins as "Inline visualizations", reports whether Claude can show interactive charts and diagrams in a conversation.

These values are the enforced state for the organization and may differ from what is configured in the admin console. They leave out limits that come from a member's role.